**Commenter and Editor access: comment rules for invited people**

"Commenter" and "Editor" are the access levels that let people you invite by email to a Claude artifact leave comments (email invitations are in beta on Pro, Max, Ultra, Team, and Enterprise plans). Their commenting is limited. They can't mention people, and they don't get email notifications about comments. Asking Claude in a comment isn't available to them, except in a doc, where people with "Editor" access can do it. They can't comment at all on a sheet, or on any artifact that's also shared with "Anyone with the link."